**Questions and answers: what the Zapier plugin for Claude connects to**

*Where is the plugin listed?*
It appears in the Claude marketplace under the name Zapier, at claude.com/marketplace/plugins/zapier.

*What does it let a user do?*
The listing's own sentence is "Discover, enable, and execute Zapier actions directly from your client." An action is an operation that gets carried out, and the client is the application that the user works in.

*How many apps does it cover?*
That depends on which line of the listing is read. The headline description claims that the plugin automates workflows across 10,000+ apps. In the body text of the same listing, the claim is that it connects 8,000+ apps to an AI workflow. Both numbers are the listing's own claims, and it does not reconcile them.

*Which services are mentioned by name?*
The listing names Facebook Lead Ads, Typeform, LinkedIn, Instagram, YouTube, Google Ads, Telegram, and webhooks as services for which it offers triggers and actions. A trigger is an event that starts an automated workflow.

*Are those eight the whole range?*
No. Either app count, 8,000+ or 10,000+, runs into the thousands, while only eight entries are named, beginning with Facebook Lead Ads and ending with webhooks. The other apps are counted in the listing's description but are not identified there.